An administrator who manages Claude Code across an organization may need to know which machines picked up a managed source nobody expected, which ones have a failing policy helper, and what reason a machine had for refusing to start. One OpenTelemetry event answers all three questions, except that interactive sessions in folders that haven't been trusted don't export their refusals. The event is `claude_code.managed_settings_resolved`, and it needs Claude Code v2.1.274 or later.